**Our MES downtime export has no `safety_flagged` column. I'm guessing the rule that blocks unflagged records doesn't apply to those rows?**

Correct. In the `daily-production-report` skill of Anthropic's Claude for Manufacturing plugin, the `safety_flagged` check covers records whose `source_system` is `breakdown_diagnosis`, which follow a contract, and such a record is blocked when the flag is absent. Rows from the MES or historian export are not contract records and are left exactly as they are. They never carry the field, so its absence there means nothing. The skill also gives the practical reason: blocking those rows would empty the report.